Ingrid runs a Linux server at home, and Claude Desktop is showing her a fingerprint on her first SSH connection to it. She has nothing to compare it with yet.

The fingerprint identifies the host key, which proves which machine she's reaching. Because she manages the server and it runs Linux (macOS works the same way), she can get its own fingerprint by running this on the machine, at its console or over a connection she already trusts:

```
ssh-keygen -lf /etc/ssh/ssh_host_ed25519_key.pub
```

If she was shown an ECDSA or RSA key, she replaces `ed25519` with `ecdsa` or `rsa`. For a machine that someone else manages, she would ask that person for its host key fingerprint. She selects **Trust and connect** only on a match, and doesn't connect if the fingerprints differ or can't be checked.